Hosting a curated collection of Claude Code plugins, known as a plugin marketplace, has a short list of requirements according to Anthropic. The host can use any of three locations: a git repository, a GitHub repository, or a URL. Whichever is chosen, it needs one properly formatted file for the marketplace, and that file is `.claude-plugin/marketplace.json`.